**If I flip async tools on for my scheduled Claude agent right now, does the session that's currently running pick it up? And is there any downside?**

The running session won't change. A scheduled deployment in Claude Managed Agents (beta) starts a session per run, and each session copies the deployment's `async_tools` value when it starts. Setting it to `{"type": "enabled"}` takes effect from the next run, and the same timing holds for switching to `{"type": "disabled"}`.

As for downsides, async tools can add runtime and token costs to each run. On a recurring schedule, that possible extra cost applies to every run that starts with them enabled, which is worth weighing before you turn them on.